An environment config in Claude Managed Agents defines the sandbox that an agent runs in, which is where the agent's tools execute. It is reusable across agents: the same environment config can serve more than one agent definition. It is supplied separately from the agent config, which carries the tools, skills, model and system prompt.